`POST /v1/organizations/plugins/{plugin_id}/versions` uploads a new version of a plugin, and `POST /v1/organizations/plugins` uploads a new plugin. A Claude Enterprise pipeline that publishes through these Plugins API endpoints is blocked while the organization's customer-managed encryption key is unavailable. Both calls return `400` with `cmek_key_disabled` or `cmek_key_network_blocked`, and `503` can occur too. The block is lifted by restoring the key.